**Q: I'm building the front end for the commerce-agents shopping agent. What's the difference between the `ui`, `ui_partial` and `cart_update` events, and where are they defined?**

The event types that `ShoppingAgent.stream_turn` yields in anthropics/commerce-agents are listed in `commerce_common/streaming.py`. A `ui` event carries a validated, enriched payload. A `ui_partial` event carries the same component while the call that produces it is still streaming. A `cart_update` event carries the whole cart after a write, so the host receives the entire cart and not just the change.

The host renders these events. In the runtime's usage example, each one is passed through `to_sse`, imported from `commerce_common.streaming`, before being sent:

```python
async for event in agent.stream_turn(messages, session, state):
    send(to_sse(event))
```